"Building AI-native: Inside the stacks powering Cognition, Gamma, and Harvey" was a session at Code with Claude in San Francisco. It brought together three teams that build AI-native products, namely Cognition, Gamma and Harvey, to discuss the architectural decisions behind their stacks. A recording of the session can be watched from its page on claude.com.